An organization that hit its spend limit or ran out of credits could, before Claude Code 2.1.239, leave a persistently retrying session waiting indefinitely for a reset. From 2.1.239 onward, those two errors cause an immediate failure in place of the wait. The change applies to Claude Code's persistent retry mode, identified in Anthropic's changelog as `CLAUDE_CODE_RETRY_WATCHDOG`.